Claude Opus 5.5 with a Claude Fable 5.1 advisor ran five attempts per task on Anthropic's internal agentic-coding benchmark on September 19 to 20, 2026. One task failed its setup check, leaving 1,845 scored attempts. In this setup Claude Opus 5.5 did the work at `high` effort and consulted Claude Fable 5.1 for advice. Against Claude Opus 5.5 alone at `medium`, its default, the pairing scored 3.5 points higher and cost about 3.5 times as much.